# Sharing a name, differing in availability: a short lesson on Claude models

A model's family name tells a developer little about whether it can be called. Two labels, limited access and retired, restrict that.

**Limited access** applies to Claude Mythos 5.2, Mythos 5.1 and Mythos 5. An organization must be verified through Anthropic's verification programs, such as the Cyber Verification Program, before using them. The way in is an application to the program that covers the intended use case.

**Retired** models may survive on other cloud platforms, and the exceptions are specific:

- Claude Models on Google Cloud (Google managed) still offers Claude Opus 4.1, Claude Opus 4 and Claude Sonnet 4.
- Bedrock still offers Claude Opus 4.1.
- Amazon Bedrock (bedrock-runtime) still offers Claude Sonnet 4.5.

So a team on Bedrock finds no exception for Opus 4 or Sonnet 4, and a team on the Google-managed platform finds none for Sonnet 4.5. Older models without either label might still be available too, but the latest models should be the default where possible.

**Family membership** is a separate question, answered by the `line` field in each Models API entry. It names the model line, so Claude Opus 4.5 and Claude Opus 4.6 both report `opus`, and it is `null` when a model has no line. An application that groups models, such as a picker, should read `line` and not infer it from `id`. It should also accept unfamiliar values, since Anthropic might introduce more lines.